Aiko's Model Context Protocol (MCP) server helps a lab look up reagent data. She sent her lookup tools along with a request to the client's model, got back a reply asking for one of them, and then waited for the client to run it. Nothing happened.

Under SEP-1577, the MCP proposal created on 2025-09-30 that added tools to sampling, tool calling requires a server-side tool loop:

1. The server sends `sampling/createMessage` with `tools`.
2. The sampling response may contain tool calls.
3. The server calls those tools itself.
4. The server calls `sampling/createMessage` again to inject the tool results.

Aiko's server has to do steps 3 and 4. The client must also declare the `sampling.tools` capability. Since SEP-1577 records the design as accepted, the current MCP specification decides the exact requirements.